How long can the generated text run? For Anthropic's Claude Opus 4.8, the ceiling is 128K output tokens. The changelog entry for the model puts it in one short line: "Output runs to 128K tokens." That number describes what the model writes, which is billed at $25 per million output tokens on Claude Opus 4.8, the same output rate as Claude Opus 4.7.